**I kicked off a twelve-hour alignment on our lab server through Claude Science. Can I see how it's doing from my phone without opening my laptop?**

Yes. Once the job is running on a machine you connected, open that same chat in the Claude mobile app and ask Claude how the job is going. The app may ask you to confirm it's you or to sign in again.

What has to stay running depends on how you connected. With remote control, the machine needs to remain connected, and on Linux you should answer yes when setup asks to keep it running. With SSH, your own computer has to stay awake with the Claude desktop app open.